**Q: My Zoom app is a single-page web app, and I might ship a mobile version later. I figured I could handle auth the same way a backend server does. Will that work?**

No. According to the `zoom-oauth` skill in the partner-built Zoom plugin (Anthropic's knowledge-work-plugins repository), mobile apps and single-page apps (SPAs) are public clients, which can't keep secrets, unlike backend servers, which are confidential clients. Public clients require PKCE, short for Proof Key for Code Exchange (RFC 7636). They also use the OAuth `state` parameter for protection against CSRF (cross-site request forgery). The skill recommends three files in order: `concepts/pkce.md` on why PKCE is required, `examples/pkce-implementation.md` for a complete code example, and `concepts/state-parameter.md` for CSRF protection.